**Question:** I maintain dashboards built on Claude Code's OpenTelemetry events. Did anything change in the plugin events for plugins synced from claude.ai?

**Answer:** Two fields changed in Claude Code 2.1.246, both for plugins synced from claude.ai. First, `plugin_id_hash` now reflects the plugin's real marketplace. Second, `enabled_via` has the value `admin-install` when the plugin was installed by an admin.

If your dashboards group or filter synced plugins by `plugin_id_hash` or `enabled_via`, keep in mind that events from 2.1.246 follow these rules, and that `admin-install` is the value to look for when identifying admin-installed plugins among them.